`https://api.anthropic.com` and `https://platform.claude.com` are Anthropic's two audiences for the JWT (identity token) that the Claude Platform on AWS gateway obtains from AWS STS on a caller's behalf. A token request that names neither value, or that is made by something other than the gateway, is not covered by the STS grant in three AWS managed policies. The action limited in this way is `sts:GetWebIdentityToken`, and the policies that limit it are `AnthropicReadOnlyAccess`, `AnthropicLimitedAccess`, and `AnthropicFullAccess`.